**Q: If Claude agents are acting on insurance claims inside DXC Assure, how would a regulator find out who decided what? And can the agents decide anything they like?**

DXC Technology's Assure platform records every action, whether a person or an agent took it. DXC executive Bill Pieroni put it this way in Anthropic's case study: "Every action is recorded: who decided, what basis, what moment, whether it's a person or the agent." With that record, a regulator can reconstruct any decision end to end. The agents do not have free rein. The Claude-powered agents operate inside set authority levels, and humans own the checkpoints on calls that carry material, legal or financial weight.